Forking is a session management operation in the Claude Agent SDK, part of the functions that arrived in the Python package `claude-agent-sdk` v0.1.51. A session, meaning a conversation stored as a transcript on disk, can be forked at any point. The fork can then be resumed as a live call to `query()`, the SDK function that runs the agent. The original conversation is not lost, so the user can take the fork in a new direction.